**Resuming a titled Claude Code session with `-p`**

A title given to a session through `/rename` or `--name` became usable for resuming that session from the command line with `-p`. Claude Code 2.1.101 made this improvement on April 10, 2026. The title went in place of `<name>` in the following command:

```bash
claude -p --resume <name>
```